At an insurance company with several thousand employees, Gareth spends his Monday mornings opening accounts one at a time to adjust who can use which AI tool and how much each person may spend. The list grows with every new hire.

Role-based access controls (RBAC) in Claude Enterprise replace that routine. RBAC lets an admin group users and manage their access to Claude surfaces, such as Claude Code or Claude Cowork, and their consumption budgets as a unit rather than individual by individual. It is the most scalable way to govern usage in larger organizations.

Gareth can create groups manually or sync them from his company's identity provider. He then assigns custom roles to each group to grant surface access, and a group spend limit that each member inherits. The access granted by those roles takes effect only for members whose organization role is set to Custom.